**Decision Guide: Output Style or Plan Mode in the Claude Agent SDK?**

Two Claude Agent SDK features change an agent's behavior in different ways. Output styles govern how the agent writes. Plan mode governs whether it acts.

**Choose an output style when the readers differ.** Suppose the same agent is used by people with different levels of expertise or different priorities. Define a style for each group, each in its own markdown file, and keep a single agent for all of them.

**Choose an output style when the work is not software engineering.** Styles alter the system prompt that Claude Code has underneath and drop its software-engineering-focused portions. A chief of staff agent advising a CEO on growth and finances is such a case, and the developer gains more control over it.

**Choose plan mode when the task is complex.** Planning up front reduces errors, makes review possible and improves coordination. Once the planning phase is over, the agent also has a thread to follow for the whole of its execution.

**Choose plan mode when nothing should change yet.** In this mode the agent analyzes requirements, proposes solutions and outlines steps in a detailed execution plan. It does not modify files, execute commands or make changes. Setting `permission_mode="plan"` turns it on.

| Need | Feature |
|---|---|
| Different writing for executives and technical readers | Output styles |
| More control for a use case beyond software engineering | Output styles |
| A detailed plan with no actions taken | Plan mode |
| Review before a complex task is carried out | Plan mode |